A backend engineer named Tomás expects to spend an afternoon reading benchmark code before he can compare models. He doesn't know where to add the extended thinking and effort settings, which airline tasks make a reasonable subset, or how to interpret the output.

In Anthropic's "Picking the Right Model" workshop, the `eval-audit-and-sweep` skill covers those three questions for tau2-bench, Sierra's open-source benchmark for agentic tool use. Phase 2 of the skill, the sweep that follows the Phase 1 audit, reads a companion file written specifically for tau2-bench. The workshop folder lists `references/tau2-bench.md` as holding the sweep specifics for that benchmark. From the companion file, the skill already knows where to patch the harness for thinking/effort, which 20 stratified airline tasks to use, and how to read results. After his smoke test passes, Tomás opens Claude Code in the `tau2-bench` directory and asks it to run the skill.